For commenting line by line on a git diff, a commit or a PR, the code review template to load is `diff-review.md`. Exploring a codebase's architecture through layer diagrams, data flow and component relationships calls for `code-map.md`. Reviewing a document by approving, rejecting or commenting on suggestions points to `document-critique.md`. All three sit in the `templates/` folder of the `playground` skill, which Anthropic publishes in its claude-plugins-official repository.